**Where, among the Google-managed and Microsoft Foundry options, can I still try interleaved thinking with Claude Opus 4.5? I want to compare it against a newer model.**

Two of the three platforms list it. Claude Models on Google Cloud (Google managed) and Microsoft Foundry (hosted on Anthropic) both give Claude Opus 4.5 beta support for interleaved thinking, which is reasoning between tool calls, on the Messages API. Microsoft Foundry (hosted on Azure) leaves Claude Opus 4.5 off its list for this feature, where the only beta entry is Claude Haiku 4.5.

For your comparison, set up the Claude Opus 4.5 side correctly: it interleaves only when the request uses the deprecated extended thinking and includes the `interleaved-thinking-2025-05-14` beta header.